# How to prepare Claude Cowork for an engagement survey readout

These steps come before the prompt that asks Claude to turn open-text survey responses into a People brief, a one-page summary of themes, quotes, and action plans.

**1. Add the Human Resources plugin if you can.** It includes `/org-planning` and other org-health skills that are built to cluster open text, weight by frequency, and draft an action plan. When your admin manages plugins and this one isn't available yet, move on, because the prompt works without the plugin.

**2. Connect your tools.** Add one connector for each tool that Claude should use. Permissions and access remain under your control. The suggested set is:

- Gusto, which supplies headcount and team structure so that themes break down by org, tenure, and manager.
- Google Drive.
- Slack, which is optional and lets Claude read open-ended responses dropped in the survey channel.

**3. Build the working folder.** Drag three files into a single folder on your machine: the raw survey CSV, the org roster used for segmentation, and last cycle's brief. For example:

```
People / engagement-Q2
  engagement-q2-export.csv
  org-roster-apr.csv
  q1-people-brief.docx
```

**4. Point Claude at the folder.** Claude reads its inputs there and writes the People brief and action plan back to the same place. With the export and the roster side by side, the team and tenure cuts follow your real org structure.

**5. Create a project if the survey is quarterly.** Make it from the parent engagement folder, so earlier cycles and your anonymization rules stay attached.